A crossword-construction app stores one agent definition but swaps in a different model for free-tier users when each session starts. It also uses an advisor. Only free-tier sessions are refused with a 400, and the developer suspects the advisor.

The advisor isn't the cause. In Claude Managed Agents (beta, header `managed-agents-2026-04-01`), creating a session with async tools triggers a model check, and the advisor's model is left out of it. For the agent's own model, the API checks the model that results after any configuration overrides. The free-tier swap is such an override, so that model is the one tested, whatever the stored definition says. Models of listed predefined agents are checked too.

The error, `does not support async tools` with code `async_tools_unsupported`, names the model at fault. The fix is to override with a model that supports async tools, or to omit `async_tools` for those sessions.